An in-house employment counsel finishes reading a review of a planned dismissal and wants to decide her next move herself, with the options laid out clearly.

The termination-review skill in Anthropic's employment-legal plugin tells Claude to end with a next-steps decision tree, following the `## Outputs` section of the plugin's CLAUDE.md configuration file. There are five default branches:

- draft the X
- escalate
- get more facts
- watch and wait
- something else

The skill calls these "a starting point, not a lock-in" and tells Claude to customize the options to what the review just produced. The counsel should therefore expect branches fitted to her case rather than a fixed menu. The division of labor is stated in one line: "The tree is the output; the lawyer picks." She chooses which branch to take.